The v2 client runtime is the component through which Claude Code connects to MCP (Model Context Protocol) servers, the servers that give Claude Code access to your tools, databases, and APIs. On Claude Code v2.1.323 or later, it is the only runtime used for these connections. It is built on MCP TypeScript SDK 2.x and supports MCP protocol revision 2026-07-28.